**Letting Claude attach a file to Gmail or save it to Google Drive**

Every Friday, Daniela, a sales coordinator, had Claude prepare a report in Claude Desktop. Then she attached the file to a Gmail message herself and dragged a copy into Google Drive. She asked her administrator whether Claude could do those last steps.

The managed configuration key for this is `mcpFileUploadsEnabled`. In Claude Desktop v20.10192.0, released 2026-12-29, setting it to `true` began to also let Claude attach files to Gmail messages and save files to Google Drive. Her administrator sets the key to `true`, and Daniela needs that version of the app or a later one.

An earlier release, v19.56994.1 (2026-12-22), added an approval step: Claude asks once per server before the first file it sends, and a scheduled task moves no files until a user approves.